**Why a server briefly needs two signing secrets**

For a short period, genuine Inference hooks requests from Anthropic may carry a signature made with a secret that was just replaced. The window lasts about a minute, and requests already in flight add to it. An AI security server, the verdict service that a Claude Enterprise organization hosts, would turn these late arrivals away if it knew only the new secret. It should treat a match against either the old or the new secret as valid through the switchover. This situation follows a rotation of the signing secret, which cuts over immediately.